The ECS tasks in the Claude apps gateway AWS Terraform module (anthropics/claude-code, `examples/gateway/aws/terraform`) run in the VPC's private subnets and have no public IP. All of their outbound traffic leaves through the NAT gateway. That egress covers calls to Bedrock, the identity provider (IdP), Secrets Manager, the ECR container registry and CloudWatch Logs.